**Raw API bodies arrive cut short in our OpenTelemetry data from Claude Desktop. Is the cutoff adjustable?**

Yes, in third-party deployments. Claude Desktop v2.31226.0 (2026-10-08) added the configuration key `otlpAttrMaxChars`, which set the length at which Cowork tasks and Code sessions cut captured content, such as a raw API body, in the OpenTelemetry export.

When the key was unset, the length was 61,440 characters, so longer content was cut at that point. The key accepted values from 256 to 15,000,000 characters. An administrator who wants more of each body in the export raises the number, and one who wants shorter captured content lowers it, staying within that range.